# Errata for an internal wiki page on self-hosted agents on Google Cloud

The wiki page below describes a `self_hosted` environment for Claude Managed Agents (beta) on Claude Models on Google Cloud (Anthropic managed). In such an environment a worker process on your own infrastructure claims work and runs the agent's tools. Five statements need correcting.

**Draft: "Start the worker with `ant beta:worker`."**
Correction: no pre-built worker supports this platform. That rules out `ant beta:worker` and the Python, TypeScript and Go SDK helpers. Write your own worker that calls the Environments Work endpoints directly, using the reference at `https://platform.claude.com/docs/en/api/beta/environments/work.md`.

**Draft: "Generate an environment key in the Console and hand it to the worker."**
Correction: Console-generated environment keys don't work here. The worker signs in with Google Cloud credentials.

**Draft: "The worker must have `roles/claude.admin`."**
Correction: the role it needs is `roles/claude.user` on the project. The admin role does function, but it adds organization-level access on top.

**Draft: "Give each team its own workspace to keep their workers apart."**
Correction: the role applies to every workspace in the project, so a workspace does not limit a worker's reach. A team that needs separate access gets a project of its own, and a separate project also means a separate Anthropic organization.

**Draft: "Attach the shared memory store when you create the session."**
Correction: memory stores aren't supported for sessions on self-hosted environments on this platform. Point the session at a `cloud` environment, where Anthropic runs the container and stores attach as usual. Claude Platform on AWS has the same gap, and there the attempt is rejected at session create.